**Variations compared with personalization in the Etsy plugin for Claude**

The Claude marketplace plugin Variations & Personalization for Etsy sets up two different kinds of buyer choice, and it has a separate skill for adding each. Variations cover sizes, colours and styles. Personalization covers text, dropdown and photo upload fields for buyers. Before anything reaches the Etsy listing, the plugin shows the seller the full grid.

| | add-variations | add-personalization |
|---|---|---|
| What it puts on the listing | Variations such as size, colour, material or style | A text field, a dropdown or a photo upload |
| Pricing | A price for each combination | An optional extra price |
| Also set | Stock for each combination | Clear instructions |
| When it is used | The seller wants to add options, sizes, colours or different prices | The seller offers items such as custom, engraved or printed goods |

A combination is one specific set of options, for instance one size in one colour. Under add-variations, price and stock attach at that level. With add-personalization the extra price is optional, so a field can be added without one.

Photos appear on both sides, in different roles. A photo upload is a personalization field for the buyer, created by add-personalization. The seller's own listing photos are handled by a third skill, option-photos, which links them to variations so that the picture changes when the buyer chooses a colour or style. That skill is used when a seller wants variation photos or says the photo does not match the chosen option.